**`spawn-runner` hook: validation and failure handling**

The `spawn-runner` hook is the hook you write so that an orchestrator can start on-demand self-hosted Claude Code runners. When those runners sit behind the self-hosted Agent Proxy (public beta), the hook should check the shape of each value that it writes into a manifest or a command. If something fails, the hook should print a fixed message and keep the failure retryable.